**Worked example: what Claude Code loads in an AGENTS.md repository**

A developer runs Claude Code v2.1.285 in `shop/`, with the **Project instructions** setting, which selects instruction files, left at its default. These files exist:

- `~/.claude/CLAUDE.md`, her personal instructions
- `shop/AGENTS.md` and `shop/.claude/AGENTS.md`
- `shop/.claude/rules/style.md`
- `shop/api/AGENTS.md`
- `shop/web/AGENTS.md` and `shop/web/CLAUDE.md`
- `lib/CLAUDE.md` and `lib/AGENTS.md`, outside `shop/`

No `CLAUDE.md`, `.claude/CLAUDE.md`, or `CLAUDE.local.md` counts in `shop/` or above it.

**At session start.** Claude reads both `shop/AGENTS.md` and `shop/.claude/AGENTS.md`, and it would read such files in parent directories too. Her `~/.claude/CLAUDE.md` and the `.claude/rules/` file don't block `AGENTS.md` and continue to load beside it. An organization's managed `CLAUDE.md` would be treated the same way.

**Opening `shop/api/orders.ts` with the Read tool.** Claude now reads `shop/api/AGENTS.md`, because `api/` has none of the three `CLAUDE.md` files.

**Opening `shop/web/cart.tsx` with the Read tool.** `shop/web/AGENTS.md` stays unread, since `web/` has its own `CLAUDE.md`.

**Adding `lib/` with `--add-dir`.** With `CLAUDE_CODE_ADDITIONAL_DIRECTORIES_CLAUDE_MD` set, `lib/CLAUDE.md` loads and `lib/AGENTS.md` doesn't.

**An import that leaves the project.** Suppose `shop/AGENTS.md` has an `@path` import pointing at a file in `lib/`, outside the working directory. Claude Code shows no prompt for it. The file loads only if she approved external imports for this project earlier. Had the same import been in a `CLAUDE.md`, Claude Code would have asked for approval when the interactive terminal session started.